Starting over with a Claude that remembers nothing from before means wiping every saved memory, and the memories belonging to projects go too. There is no undo after the confirming click, so anyone who may want the old context back should choose Pause memory, which keeps it. Turning the feature on again later begins with an empty memory. The irreversible option, shown when disabling the Generate memory from chats toggle in Claude's Settings, is Reset memory.